# Console form guide: what to fill, keep and ignore for a tunnel test session

Once the MCP tunnels quickstart containers are running, the remaining work happens in the Claude Console. MCP tunnels are a research-preview way for Claude Platform to reach a private MCP server. Open the Sessions page at `platform.claude.com/sessions` and click **Create session**. Each control in that flow calls for one of three treatments.

| Control | Treatment | Value or action |
|---|---|---|
| **Agent** dropdown | Fill | **Create new agent** |
| Agent name | Fill | A name of your choice |
| Model | Keep | The prefilled model |
| **MCP servers** | Fill | Click **MCP server**, then select your tunnel |
| **Subdomain** | Fill | `echo` |
| **Path** | Fill | `mcp` |
| **Connect** or **Needs vault** on the card | Ignore | None |
| Environment | Fill | Select one |

Two rows deserve explanation. The labels **Connect** and **Needs vault** are safe to disregard in this test for a specific reason: the quickstart's sample server has no authentication requirement. That reasoning covers the sample server only.

The environment row can produce a warning that the chosen environment blocks MCP servers. Unlike the card labels, this warning has a follow-up: read "Use the tunnel in an agent".

After the environment is chosen, click **Create session** again to finish. The agent then has the server at `https://echo.<your-tunnel-domain>/mcp` attached.